An existing Amazon Bedrock private offer calls for one extra step before a customer gets started with Claude Platform on AWS: contacting the Anthropic or AWS account representative. The purpose of that conversation is to ensure the customer's discounts are applied correctly. It has to happen first because discounts cannot be applied retroactively to usage incurred before the private offer is accepted.